**Can I point the Claude Science desktop app at a folder we back up? I assume it carries people's existing conversations over.**

You can change the folder, but nothing is carried over. In config.toml, the app's per-member settings file, this key places conversations, artifacts, and workspaces in a location you manage, for example a new folder covered by your backup tooling:

```toml
data_dir = "<path>"
```

Put it at the top, above the first line in square brackets. Whatever work is already on the computer remains in the old folder, and Claude Science stops showing it. On macOS, choose a data folder inside the member's home folder. The standalone desktop app has closed (access ended December 16, 2026; January 8, 2027 for Enterprise), and Claude Science is now in Claude.